Cloud platform credentials take the place of the environment service key, `ANTHROPIC_ENVIRONMENT_KEY`, when you use Claude Managed Agents (beta) through a cloud platform. The self-hosted worker authenticates with the credentials of that platform. One rule applies on every cloud platform: run tool calls where they can't reach the worker's cloud credentials or the cloud metadata server. The platforms that support Managed Agents in beta include Claude Platform on AWS and Claude Models on Google Cloud (Anthropic managed).